**Seeing what Claude has written down**

A bookkeeper notices Claude formatting dates in a way she stopped using months ago. She has been digging through application folders for the file responsible.

Claude Desktop on third-party (3P) has a page for this, where sessions run on the device and the organization's configuration turns on the Claude tab. She goes to **Settings > Your Claude** and clicks **Open** next to **Claude's memory**. Memory is the set of notes in which Claude records her preferences, project context, and corrections.

The page shows each note with a summary and the time of its last update, and a project's notes appear under the project's name. She can read, edit, and delete each one there. On versions before Claude Desktop 20.3155.0, her device must also be able to run Claude's virtual machine.